A nonprofit's treasurer sees an adjustment on this month's Claude API bill that nobody on the team requested. She wants to trace where it came from before approving the paperwork.

The adjustment is the "Applied balance" line, which shows an existing account balance applied automatically to the invoice. It comes from one of two places:

- A previous invoice totaled less than $0.50, the minimum amount Anthropic's billing system can charge, so it rolled into this invoice.
- The account carried a credit, for example from a credit note or an overpayment, and that credit was applied automatically.

She checks for both. Last month's usage was well above $0.50, which rules out the first source. The bank records show that the organization overpaid an earlier invoice, and that overpayment accounts for the line.